**Q: Our developer built a Claude Desktop extension for staff. I assumed only an Owner could publish it to the organization. Is that right?**

That depends on your plan. Desktop extensions, which are local MCP servers packaged as `.mcpb` files, can be uploaded for organizations on Claude Team and Enterprise plans. An Owner can do the upload. On Enterprise plans, so can a member whose custom role sets **Libraries** to **Can manage**.

If you're on Enterprise and your developer's custom role has that setting, they can upload the extension without an Owner. On a Team plan, an Owner does it. After the upload, members install the extension themselves from the directory in Claude Desktop, and if the allowlist is on, the extension has to be added to it first.